**I'm new to the Claude API. When I specify a Claude Code managed settings mode as a parameter, what values can it take?**

There are two. In the beta Claude API, the parameter type for the Claude Code managed settings mode is `BetaClaudeCodeManagedSettingsModeParam`, and it is one of two objects that differ in their `type` field.

`BetaClaudeCodeManagedSettingsOrganizationModeParam` stands for the organization mode:

```json
{ "type": "organization" }
```

`BetaClaudeCodeManagedSettingsRBACGroupsModeParam` stands for the RBAC Groups mode:

```json
{ "type": "rbac_groups" }
```

Both strings are lowercase, and `"rbac_groups"` is plural and written with an underscore. The endpoint that changes an organization's mode is `POST /v1/organizations/claude_code/managed_settings/configuration`, which can also change the RBAC Group order in the same atomic write.